**Contents and timing of `workflow_run.error`**

`workflow_run.error` includes an `error` object with a `type` and a `message`, and the message is safe to log. Claude Managed Agents (beta) sends it for an error of a workflow run (one execution of an agent-written program) or for a start the server refused. A run that ends in `error` gets this event ahead of its `workflow_run.status_ended`, carrying the same error. The event is not an end marker: if it has a `workflow_run_id`, continue tracking the run.